Kenji keeps a homemade spreadsheet of investigators his company has worked with, sorted by his memory of who recruited quickly. A new study in an unfamiliar disease area is coming, and the spreadsheet has almost nothing to say about it.

Site Ranking, a service of the Medidata connector in Claude, addresses this gap. It takes various inputs about the study, such as the planned phase and the indication, and ranks sites based on predicted enrollment rate. That ranking helps inform the site selection strategy for a disease area of interest or for a specific planned study. Kenji gives Claude his phase and indication, receives the ranked sites, and can then use those predicted sites for deeper analysis with Claude. His company must subscribe to Medidata's Intelligent Trials/Study Feasibility application, with subscription access that matches his queries.